**Q: Our CLAUDE.md already exists and has drifted a bit. What rules does the claude-md-improver skill set for editing one?**

The skill's `templates.md` reference, in the claude-md-management plugin of Anthropic's claude-plugins-official repository, sets four update principles that apply when updating any CLAUDE.md file:

1. **Be specific**: use actual file paths and real commands from the project.
2. **Be current**: verify information against the actual codebase.
3. **Be brief**: keep to one line per concept when possible.
4. **Be useful**: ask, in the reference's words, "Would this help a new Claude session understand the project?"

For a file that has drifted, the second principle means checking each path and command against the code as it stands now, and the fourth gives you a test for whether an entry is worth adding or keeping.